**Questions and answers on "Agents you can coach: how Asana builds human-agent teams with Claude"**

*Who wrote it, and where does it fit?*
Aleksandra Todorova and Kristen Swanson published it on claude.com on September 29, 2026, after talking with Asana Chief Product Officer Arnab Bose. Two posts preceded it in Anthropic's series on building human-agent teams: one on lessons from working with multiplayer AI at Anthropic, and one on how Slack turns workplace conversation into context for agents.

*How do Asana employees use Claude?*
It is their default AI tool and is connected to Google Drive, Slack, Asana, and other platforms they use. According to Bose, a person takes an idea, a Slack conversation, a Zoom recording, a Databricks report, or Google Docs content, talks it through with Claude, and moves it into Asana's projects and tasks.

*What is an AI teammate?*
That is Asana's name for its AI agents. Their shared memory retains information from previous instructions, so several users can reuse it to finish tasks faster. In Bose's words, "AI teammates can be coached and trained as if they were a person on your team."

*Where are an agent's details recorded?*
Every agent has a profile page showing its name, purpose, permitted users, administrators, instructions, skills, integrations, and permissions. Bose said "Asana is a contained work surface," in which a team can grant access to specific projects instead of everything, to specific documents, or to a mix of documents and apps.

*Can colleagues watch an agent work?*
Yes. A task assigned to an AI teammate is visibly being done by an agent, which posts its research plan and the steps it took. Everyone with access to that task can read the activity, comment, and steer the agent toward the result they want.